Setting up an agent involves deciding what its core system prompt says, which packaged capabilities it has and which outside servers it can reach. The capabilities are Skills, with xlsx, pptx, pdf, nda-review, docx and bigquery as examples. The outside reach comes from equipped MCP servers, which link to remote MCP servers located elsewhere on the internet. In the Agent Skills architecture on Claude Platform, these three pieces together are called the agent configuration.